After every change to her menu bar utility, Anneke compiles it, launches it, opens preferences and drags a slider to confirm that a label updates. Claude Code writes the Swift for her, yet this check remains manual.

Computer use in the Claude Code CLI can take it over, because it lets Claude open apps, click and see the screen. It requires macOS 14 or later and an interactive session, on a Pro, Max or Ultra plan (public beta on Team and Enterprise). With `computer-use` enabled in `/mcp`, she can have a macOS or iOS build compiled and verified in one pass:

```text
Build the MenuBarStats target, launch it, open the preferences window,
and verify the interval slider updates the label. Screenshot the
preferences window when you're done.
```

Claude runs `xcodebuild`, launches the app, interacts with its UI, and reports what it finds.